The IT administrator at a fabrication shop has not yet linked any business system to Claude. A buyer wants to collect supplier prices this week and asks whether she has to wait for that work to finish.

She doesn't. The `supplier-quote-request` skill in the Claude for Manufacturing plugin requires no connector, meaning no live link to a plant system. It runs on an uploaded drawing, pasted quantities and pasted bids.

When the administrator does connect systems, the skill can read two kinds:

| System | What the skill reads |
|---|---|
| ERP (Oracle NetSuite or Infor M3) | item master, usage history, vendor records, purchase-order history |
| Microsoft 365 | drawings, specifications, templates, supplier replies |

The plugin's README says connectors make things fresher and are never mandatory. Either way, only the buyer sends anything to a supplier, awards work or places an order.